**Listing which models were blocked during a Claude Fable 5 turn**

To report that Claude Fable 5 was blocked by a safety classifier and Claude Opus 4.8 continued, Python code using the Anthropic SDK can scan the response content from a server-side fallback request (beta, Claude API and Claude Platform on AWS):

```python
def fallback_hops(response):
    hops = []
    for b in response.content:
        if getattr(b, "type", None) == "fallback":
            d = b.model_dump() if hasattr(b, "model_dump") else dict(b)
            hops.append((d["from"]["model"], d["to"]["model"]))
    return hops
```

Each pair comes from a marker the Messages API inserts at a switch point: the `{"type": "fallback"}` content block, with `from` and `to` objects. An empty list does not prove that Fable 5 answered, since sticky-served turns, sent directly to the fallback model, lack the marker.